An author working in a memoir-editing app decides at chapter nine that she wants British spelling from now on. The app's code appends that rule to the system prompt and resends the whole manuscript conversation to Claude, and that one turn costs far more than its neighbors.

A mid-conversation system message fits here. It carries the new instruction inside `messages`, which keeps the prompt cache, whereas a system prompt edit invalidates the cached conversation behind it. On a cached conversation of about 100,000 tokens, Anthropic measured the edit at about 25 to 50 times the cost of the same text as a message: up to $1.26 USD against up to $0.026 USD. The test used Claude Fable 5.1, Claude Opus 5.5 and Claude Sonnet 5.5 on the Messages API.

Check which models support mid-conversation system messages first. On models that run the prefix check, the edit can also return a 400 error.